On earlier models, the agents in anthropics/commerce-agents end a turn after a round of rendered components and the chips, a rule named `round_closes_turn`. As a round streams, its `ui_partial` frames come from `StreamedRound`, which answers unparsed input with an error result. Other Messages API turn needs include dispatching tools eagerly, tool-result blocks, usage, the log record of a model call, the stop reasons that finish a turn and, on earlier models, compacting history. All of these helpers are collected in `turn.py` in the `commerce_common` package.